Dmitri manages a small data team at a company on a Claude Enterprise plan with usage-based seats. He asked each person to send the dollar figure from their own Claude settings, added them up, and got a total that doesn't match the invoice from finance.

The mismatch is not a sign of error. In Settings > Usage, the spend this month and daily spend figures show a member's usage as it counts toward that member's spend limit. They aren't billed amounts, and they can differ from the organization's invoice. They tell each person where they stand against their limit.

For numbers that should closely match the invoice, Dmitri can ask an Owner or Primary Owner for a spend report exported from the analytics dashboard, using the "Export spend report" button under How much is Claude costing?